An HVAC contractor sends Claude a few hurried notes about a commercial space that needs new equipment. He is standing in a parking lot and does not want a long questionnaire back.

For notes like these, the proposal-builder skill in Anthropic's Small Business plugin tells Claude to extract whatever the notes contain, then list what is missing as direct questions, keeping to the smallest set that would let the price be real. The skill's sample reply looks like this:

```
Enough here to draft the shape of it. Three things I need before the number
means anything:
  - Square footage of the space
  - Is the existing ductwork staying?
  - Any deadline you know about?
```

The guidance sums it up as "Three questions, not a form." The reason given is practical: the owner is answering on a phone.